**Automated quality control for scRNA-seq files**

A researcher holding single-cell RNA sequencing (scRNA-seq) data in an `.h5ad` or `.h5` file can have quality control run automatically, with MAD-based filtering and comprehensive visualizations, in line with scverse best practices. The skill that does this is Single-Cell RNA QC, part of the Bio-Research plugin that Anthropic publishes in the anthropics/knowledge-work-plugins repository on GitHub.